Setting up an MCP tunnel in Claude Enterprise takes three steps. First, an Owner (a member with the Owner or Primary Owner role) creates the tunnel and its tokens in claude.ai under **Organization settings > Tunnels**. Next, the infrastructure team uses those tokens to run the tunnel stack in the organization's network; the stack is a few containers from Anthropic's published images. Last, the Owner adds a connector for the private Model Context Protocol server under **Organization settings > Connectors**.